**Agent memory from Java: the public beta and the beta header**

Memory for Claude Managed Agents reached Java developers in public beta on 2026-04-23, through release 2.27.0 of the Anthropic Java SDK. On 2026-07-02, release 2.48.0 of the same SDK brought a beta header for agent memory, and its exact value is `agent-memory-2026-07-22`.